**Q: scANVI labeled a bunch of my cells as T cells, B cells and monocytes. How can I sanity-check that against actual biology?**

Look at known marker genes. The scvi-tools skill's label transfer reference, in the bio-research plugin of Anthropic's knowledge-work-plugins repository, uses CD3D and CD3E for T cells, CD19 and MS4A1 for B cells, and CD14 and LYZ for monocytes. For each type it prints each marker's mean expression among the cells predicted as that type. Types with no predicted cells are skipped, as are genes missing from `adata_query.var_names`.

```python
markers = {
    'T cells': ['CD3D', 'CD3E'],
    'B cells': ['CD19', 'MS4A1'],
    'Monocytes': ['CD14', 'LYZ']
}

for ct, genes in markers.items():
    ct_cells = adata_query[adata_query.obs['predicted_cell_type'] == ct]
    if len(ct_cells) > 0:
        for gene in genes:
            if gene in adata_query.var_names:
                expr = ct_cells[:, gene].X.mean()
                print(f"{ct} - {gene}: {expr:.3f}")
```